Working from memory, the developer of a birdwatching field-notes app tucked every monitoring setting for the Claude client into one nested `traces` block, on the guess that they all sit side by side.

They sit at different depths. The Anthropic TypeScript SDK configures OpenTelemetry tracing through the `openTelemetry` option of the client constructor. Within it, `tracerProvider` is a top-level key that takes the tracer provider, the OpenTelemetry object through which spans (timed records of operations) are produced. The content mode, `contentMode`, lives one level down, inside `traces`.

```typescript
const client = new Anthropic({
  openTelemetry: {
    tracerProvider: provider,
    traces: { contentMode: "content" },
  },
});
```

Written as paths, the two settings are `openTelemetry.tracerProvider` and `openTelemetry.traces.contentMode`. The fix for the field-notes app is to lift `tracerProvider` out of `traces` and leave `contentMode` where it was.